`group_by[]` and `time_bucket_width` both split results in Claude's Usage and Cost Analytics API (beta). Leave both out, and the response is a single row that totals the whole date range. With `group_by[]`, which takes up to five dimensions, each row is one combination of the chosen dimensions. This request groups by two, so it returns a row for each workspace and model pairing:

```text
GET /v1/organizations/analytics/cost?starting_at=2026-09-01T00:00:00Z&ending_at=2026-10-01T00:00:00Z&group_by[]=workspace_id&group_by[]=model
```